**I just minted a new environment key for our self-hosted Claude Managed Agents workers. Can I kill the old one right away and update the workers afterward?**

Reverse that order. A worker that is still on a revoked key gets a `401` error and gives up the session it was serving, so revoking first interrupts live work. Start by setting the new key as `ANTHROPIC_ENVIRONMENT_KEY` for every process that polls the server, and restart each of those processes. Revoke the old key only after no worker uses it anymore, with the `revoke-key` command of the `cma-server-admin` CLI. This procedure is for keys that you created yourself. The Helm charts renew their own key through the server chart's `helm upgrade`.